The subagent's own thread stream holds the full record of a tool call that the server denied under the `auto` permission in Claude Managed Agents (beta). Both the call's event and its error tool result appear there and nowhere else. Calls that need the client, such as ones paused for approval, are cross-posted to the primary thread, but a denied call is not. The denial also does not stop the subagent, which keeps running after it receives the error result.